"Transports and communication" is the middle part of "Model Context Protocol: Advanced Topics", a Claude Academy course on the Model Context Protocol (MCP). Five lessons make it up. It begins with "JSON message types" and continues with "The STDIO transport". The remaining three deal with StreamableHTTP: "The StreamableHTTP transport", "StreamableHTTP in depth" and "State and the StreamableHTTP transport".